# Preparing a Job Offer in Claude Cowork: The Offer Process and the Human Resources Plugin

Closing a finalist takes several documents, and Claude Academy's "Offer process" use case shows HR teams how to produce them with Claude Cowork. It is listed as a 10-minute HR workflow. The result is an offer package with three parts: an email to the candidate, the offer fields filled in, and an HTML deck ready to screenshare on the offer call.

A plugin in Cowork brings a set of ready-made skills, which have slash names such as `/draft-offer`. The Human Resources plugin holds 9 skills, covering recruiting, onboarding, performance reviews, comp analysis, and org health reporting. Two of them bear directly on offers.

- **`/draft-offer`** writes the offer letter, including comp details and terms. It arrives already structured to draft negotiation guidance for the hiring manager as well, so it serves as a starting point for an offer workflow.
- **`/comp-analysis`** takes a proposed offer and benchmarks it against your company's comp bands.

The two skills answer different questions. A recruiter who wants to know how a number sits relative to the company's bands uses `/comp-analysis`. A recruiter who needs the letter itself, with guidance for the manager who will negotiate, uses `/draft-offer`.

Installing the plugin is optional for this workflow. In some organizations an admin manages plugins, and the Human Resources plugin may not be available yet. In that case the installation step can be skipped, because the prompt that builds the offer package in Claude Cowork works without the plugin.